# Where a clipboard write from Claude Code can be stopped

Text that leaves Claude Code for the clipboard can be blocked at two points: the sandbox and the terminal.

**The sandbox.** With sandboxing enabled, a clipboard utility such as `pbcopy`, `xclip` or `wl-copy` that runs inside a sandboxed Bash command can fail to reach the system clipboard. Claude pipes the text, and the clipboard keeps its old contents. Putting `pbcopy *`, `wl-copy *` or `xclip *` in `excludedCommands` isn't enough to move such a piped call outside the sandbox. The working route avoids Bash altogether: Claude prints the content in its response, and you run `/copy`. Because the Claude Code process performs that write itself, the sandbox doesn't interfere.

**The terminal.** A different obstacle arises when Claude Code runs on a remote machine over SSH, where it can't run a clipboard tool on your local machine. Outside tmux, `/copy` then sends the text to the terminal as an OSC 52 escape sequence, and the terminal chooses what to do with it. Support varies:

| Terminal | OSC 52 handling |
| :- | :- |
| iTerm2 | Ignored until **Settings > General > Selection > Applications in terminal may access clipboard** is on |
| macOS Terminal.app | Not supported |

So `/copy` gets past the sandbox, yet over SSH it still depends on the terminal, and its message doesn't confirm that the text arrived.